**Will my agent lose its mounted memory store under limited networking?**

*I'm new to Claude Managed Agents and heard that memory stores are restricted in `limited` sandboxes. My agent has one mounted. Does it break?*

Your mounted memory store keeps working. In Claude Managed Agents (beta), the memory store restrictions for cloud sandboxes with `limited` networking apply only to Claude API calls. What's affected is sandbox code that changes memory stores by calling the API at `api.anthropic.com`. Deleting a memory store that way, for instance, fails whether the key comes from the session's organization or from another one. If a script in your sandbox makes such API calls, move them out of the sandbox. The mount itself isn't subject to these restrictions.